**`nx.number_weakly_connected_components(G)` as a resolution check**

`nx.number_weakly_connected_components(G)` is the NetworkX function that the Claude Cookbook knowledge graph guide calls in Python to count the connected components of its assembled graph `G`. The count indicates how well entity resolution, the merging of name variants by `claude-sonnet-5-5`, worked. One component means that resolution did its job. Fragmented islands point to variants that should have merged but did not. The guide's Apollo example printed `Connected components: 1`.

```python
print(f"Connected components: {nx.number_weakly_connected_components(G)}")
```